To label failures on a dashboard, the developer of a language-tutoring app keeps a hand-written Python dictionary that turns HTTP numbers into words: 429 to "rate limit", 529 to "overloaded", and so on. Reviewers keep asking what each number means.

The Claude SDKs provide the name directly. `APIStatusError` is the Python SDK's class for non-2xx HTTP responses from the Claude API, and all of its subclasses expose a `.type` property. That property returns the API error type string, for example `"rate_limit_error"` or `"overloaded_error"`. Code can use it to classify errors by type name instead of by status code:

```python
try:
    msg = client.messages.create(...)
except anthropic.APIStatusError as e:
    print(e.type)
```

The dashboard can group failures by `e.type`, and the dictionary is no longer needed. The property keeps the name `.type` in TypeScript, Ruby and PHP; Java uses `.errorType()` and Go uses `.Type()`.